# Copyright Thresholds and Proof of Copying in the infringement-triage Skill

The `infringement-triage` skill is part of the ip-legal plugin in Anthropic's `anthropics/claude-for-legal` repository. It produces a list of flagged factors for attorney review and never reaches a finding. Its copyright mode begins with two threshold questions and then turns to proof.

**Ownership.** The skill first tells Claude to ask whether the claimant owns the work or is an exclusive licensee with standing. Four complications get flagged: work-for-hire issues, joint authorship, assignments and termination rights.

**Registration.** Under 17 U.S.C. § 411, registration (or preregistration) is a precondition to filing an infringement action in US federal court. An application alone is not enough. The skill cites *Fourth Estate Public Benefit Corp. v. Wall-Street.com, LLC*, 586 U.S. 296 (2019), for the rule that registration must actually have issued. If the work is unregistered, Claude is told to flag the practical bar on filing.

**Copying.** Two paths are available. The first is access plus probative similarity: the defendant had access, and the works share features probative of copying. The second is striking similarity, which applies even without proof of access when the resemblance is so striking that independent creation is unlikely.

**Substantial similarity.** The test depends on the circuit. The Second Circuit uses the ordinary-observer test. The Ninth Circuit uses the extrinsic / intrinsic test under *Krofft* and *Swirsky*. The Fourth, Seventh and Eleventh Circuits have their own variations. The skill's instruction is to apply the circuit's test and flag which one applies.

The copyright output sets out the flagged factors, a fair-use balance marked "the triage does not conclude", threshold notes on ownership, registration and safe harbor, and routing according to the practice's enforcement posture.